A parking app shows drivers a short explanation of street signs written by Claude. Its developer always read the first item of the reply and assumed it held words, which fails whenever that item is another kind of block or the reply has no text at all.

In a Claude Messages API response, `content` is a list of blocks, each with a `type`. Python code can select the text safely:

```python
text = next(
    (block.text for block in response.content if block.type == "text"), ""
)
```

The generator keeps only blocks whose `type` is `"text"`, and `next` takes the first of them. The second argument, an empty string, is returned when the response has no text block, so the app can test for empty text before displaying anything. Only the first text block is returned, and any later ones are left out.